**My system prompt tells the agent to start a workflow run for large batches, but it never does. Its config is below. What's missing?**

```json
{"type": "coordinator", "agents": ["agent_abc123"]}
```

The prompt can't fix this, because the limit comes from the type. In Claude Managed Agents (beta), `coordinator` is the older form of the `multiagent` field. An agent on it delegates only to the agents named in its `agents` list, and it can't start workflow runs, the background runs in which the server executes a program that drives many agents in phases. To get them, move the agent to the `multiagent_20261001` type with `workflows: {"type": "enabled"}`. One exception applies: on Amazon Bedrock, `multiagent` accepts only the `coordinator` type, so the move isn't available there.